**"Check the migration": what counts as passing**

"Check the migration" is the closing test after self-hosted Claude Managed Agents sandboxes move from the Agent Sandbox `v1alpha1` API to `v1beta1` on GKE. It passes when a session created after the move runs a command, a session from before the move also runs one, and `v1alpha1` is absent from both version checks. Any maintenance exclusion set on the cluster remains until every one of those results is in.